**Giving the agent freedom (Agent Skills)**

Giving the agent freedom is the instruction style that an Agent Skill should use when multiple approaches are valid and the task tolerates variation. The skill describes what matters and leaves the exact steps to the agent. A code review skill is an example, because it can list what to look for without prescribing how each check is carried out:

```markdown
## Code review process

1. Check all database queries for SQL injection (use parameterized queries)
2. Verify authentication checks on every endpoint
3. Look for race conditions in concurrent code paths
4. Confirm error messages don't leak internal details
```